**I only filter on `workflow_run.created` and `workflow_run.status_ended` when reloading a session's history. Enough for a status panel?**

That pair tells you which runs are open, but not their state or progress. To rebuild a workflow run (one execution of a multi-agent program that the agent wrote) in Claude Managed Agents (beta), list six event types:

| Purpose | Event types |
| --- | --- |
| State | `workflow_run.created`, `workflow_run.status_running`, `workflow_run.status_idle`, `workflow_run.status_ended` |
| Progress | `workflow_run.phase_started`, `workflow_run.phase_ended` |

Two cases need care in the panel. A run with no status event yet hasn't started running, so show it as not started. A run that paused after a `user.interrupt` might still show as running, so treat that label with caution for an interrupted session.